**Q: What happens on the S&P Global equity research tear sheet when there are no industry-specific numbers, like subscriber counts, for the company?**

A: The template falls back on two computed ratios. Key Operating Metrics, in the equity research template of the S&P Global plugin's tear-sheet skill, shows 2-3 sector-relevant KPIs (key performance indicators) if they are available from the data, such as subscriber count, same-store sales or NIM (net interest margin). If nothing sector-specific exists, the skill says to compute ROE (return on equity) and ROIC (return on invested capital) from the financials already retrieved. Key Operating Metrics is optional and is dropped if space is tight.